Chained prompts target one specific problem on Claude Platform: inconsistency errors across scaled workflows. A chain breaks a complex task into smaller subtasks and sends them to Claude as separate prompts. The reduction in errors comes from the narrow scope of each link, since every prompt in the chain covers a single subtask and no more. The claim is that such errors are reduced, which is different from saying that they disappear.